# Design note: two keys for file access in Claude Desktop Code sessions

Claude Desktop splits file control between two configuration keys, and a folder layout should be designed with both in mind.

## `allowedWorkspaceFolders` sets the roots

Each listed folder is an *allowed root*. The app won't start a Code session outside one. Where the sandbox is running, shell commands can't create or change most files beyond the roots, but they can still read there unless `blockReadsOutsideWorkingDirectories` or a `Read(…)` rule hides the files.

Claude's file tools are held inside the roots, with two exceptions for reads: plugin files and, in a local session, Claude Code's own plan files. Plan mode also lets the file tools write those plan files.

## `blockReadsOutsideWorkingDirectories` limits reads

The *working directories* are the session's folder plus the allowed roots, if there are any, and this key limits reads outside them. Its threat model is content that a session reads and that steers Claude into the user's files. It offers no protection against the user.

When the sandbox from `allowedWorkspaceFolders` or `allowedEgressHosts` is running, the key also hides the home directory and similar places from shell commands, including other users' home folders and mounted volumes. A sandboxed command can't read a hidden location even if the user approves it. The key needs Claude Desktop 1.46388.1 or later and a session running Claude Code v2.1.257 or later.

## Where the keys interact

Roots count as working directories, so a root that is or contains the home directory, such as `~` or `/Users`, leaves the home directory readable. List folders below the home directory instead.